**Annotated listing: one Managed Agents turn in Ruby, read in four parts**

Claude Managed Agents is reached through the `client.beta` namespace of the Ruby SDK. A session reports its activity as events over SSE (server-sent events). This listing assumes an existing `session` whose tool calls need no approval.

```ruby
# Part 1
stream = client.beta.sessions.events.stream_events(session.id)
client.beta.sessions.events.send_(
  session.id,
  events: [{type: "user.message", content: [{type: "text", text: "Summarize the repo README"}]}]
)

stream.each do |event|
  case event.type
  # Part 2
  in :"agent.message"
    event.content.each { |block| print block.text }
  in :"agent.tool_use" | :"agent.mcp_tool_use"
    puts "\n[Using tool: #{event.name}]"
  # Part 3
  in :"session.status_idle"
    break unless event.stop_reason.type == :requires_action
  # Part 4
  in :"session.error"
    puts "\n[Error: #{event.error&.message || "unknown"}]"
  in :"session.status_terminated"
    break
  else
    # ignore other event types
  end
end
```

*Part 1.* Three steps run in a fixed order: open, send, iterate. A stream delivers only what happens after it opens, so the message goes out second.

*Part 2.* These branches produce the visible output. An agent message holds content blocks whose text is printed, and a tool-use event supplies the tool's name. Event types with no branch of their own fall into `else` and are skipped.

*Part 3.* Idle has more than one meaning. A stop reason of `:requires_action` says the session is waiting for the client, so iteration continues. Every other stop reason ends the loop. A client whose calls can pause must also answer them in the tool-use branch, which this listing omits.

*Part 4.* The last two named branches behave in opposite ways. An error is printed and nothing more, since work can remain open afterwards; `&.` guards against a nil `error`, and `"unknown"` fills in for a missing message. Termination breaks with no condition attached.